Questions and answers about "Building with MCP and Claude Code: Sentry's 0 to 1 Story"

What is it?
It is an on-demand webinar published on claude.com. Its subject is how Sentry put Model Context Protocol (MCP) and Claude Code to work, told through real-world implementation stories.

Which company does each speaker come from?
One speaker is from Sentry and two are from Anthropic. David Cramer is Sentry's CPO and Co-founder. The Anthropic speakers are Jeremy Hadfield, listed under Applied AI, and Ilana Nathans, listed under the GTM team.

Is it only for experienced teams?
No. The webinar is described as suitable for someone just beginning with Claude Code and also for someone looking to scale an MCP implementation.

Does it have a question session?
Yes. The session includes a Q&A with technical experts about scaling agentic AI in an organization. Both a customer practitioner and Anthropic's Applied AI team take part, so the questions get a customer's view and Anthropic's view.

Does it show working solutions or only describe them?
It includes live demonstrations of the solutions that Sentry built, showing how the company uses MCP with Claude. Claude Code use cases are covered as well, from code review automation to complex refactoring tasks.